**Getting a `.mobileconfig` or `.reg` file for Claude Desktop on 3P**

After an administrator has configured Claude Desktop on 3P on one evaluation device, for example with Google Cloud's Agent Platform as the provider, the settings need to reach the other devices through MDM, the organization's device management tooling. Macs take a `.mobileconfig` file and Windows machines take a `.reg` file. The app generates the file itself when the administrator clicks **Export** in the in-app configuration window.